`option.WithMiddleware(first, second)` registers two middleware on an Anthropic Go SDK client at creation. Middleware is code that intercepts requests and responses, and in Go it forwards a request to the next handler with `next(req)`. The PHP and Rust SDKs have their own forms of both operations:

- PHP registers with `'middleware' => [$first, $second]` and forwards with `$next($request)`.
- Rust registers with `.middleware(first).middleware(second)` and forwards with `next.run(request)`.